**Q: What does "quality assurance" formally mean for a clinical trial? I'd like the citation too.**

A: The citation is ICH E6 Section 1.46, from the International Conference on Harmonisation (ICH) guidance on Good Clinical Practice (GCP). The protocol template in the clinical-trial-protocol skill, part of Anthropic's anthropics/healthcare repository, gives the definition in a footnote: "All those planned and systematic actions that are established to ensure that the trial is performed and the data are generated, documented (recorded), and reported in compliance with ICH GCP and the applicable regulatory requirement(s)." Quality assurance thus covers both how the trial is performed and how its data are generated, recorded and reported.